**Getting Claude Code activity into a SIEM**

A security team that wants to audit what happens in Claude Code needs a record of activity that can be forwarded to its Security Information and Event Management platform, commonly called a SIEM. Claude Code supplies that record through its telemetry export. The data to collect for auditing is the stream of OpenTelemetry (OTel) events, which can be sent on to the SIEM platform.